A blocked link is the risk that a Claude Platform admin runs by opening Anthropic's application site from the internal organization while approval is still outstanding. For a company with a separate organization for customers, the safe sequence has three parts: submit from the organization that serves customers, wait for approval, and then link the internal one. The site in question is the Verification Portal, and the program is Enterprise Frontier Safeguards (EFS), now in beta.